The foreword of Anthropic's guide on scaling agentic coding opens with a claim about the year before it was written. Over that year, it says, agentic coding tools like Claude Code became "table stakes for engineers" and served as a force multiplier for organizations of all sizes. It then sets out the critical question facing technical leaders: "How do you scale agentic coding tools from a handful of early adopters to an entire engineering organization?"